**I put the telemetry switch in our repo's project settings so the whole team's Claude Code would report metrics, but nothing arrives. Why?**

Project settings are the wrong place for it. Claude Code ignores `CLAUDE_CODE_ENABLE_TELEMETRY` in both project and local settings. It honors the variable in your shell, in user settings, or in managed settings. A value of `1` turns on OpenTelemetry (OTel) data collection for metrics and logging, and it's a prerequisite for configuring OTel exporters. In user settings, `~/.claude/settings.json`, it looks like this:

```json
{
  "env": {
    "CLAUDE_CODE_ENABLE_TELEMETRY": "1"
  }
}
```

Relaunch `claude` afterward, because OpenTelemetry monitoring reads its variables once at startup.